When you ask Claude for a dashboard, a flowchart, or a small interactive tool, the result can appear in a separate window next to your chat. The same happens with a deck, a design, a document, an image, a diagram, a code snippet, or a single-page website. Work of this kind is meant to be shown to other people, so it stays editable, you can return to it, and you can share it. Claude's name for such an item is an artifact.